Step one for an approved company that wants the beta Enterprise Frontier Safeguards (EFS) program on its vendor requests is to read what getting access changes. Several choices that come later can't be reversed by the company on its own, among them linking a further organization, picking **Customer use** and agreeing to the terms. Setup is reached at https://portal.anthropic.com, the Verification Portal, through the **Enterprise Frontier Safeguards** entry listed under **Programs**.